**Replacing Admin API keys when offboarding their creator**

An Admin API key's secret works for anyone who has a copy of it, and the key keeps working after its creator leaves a Claude Enterprise organization. Offboarding someone who created Admin API keys therefore includes three steps in sequence. Create replacement keys, switch your integrations over to the replacements, and then delete the old keys. Deletion is the final step, done after the integrations have moved.